**Where errors and failed tool calls surface**

*Terse version: Claude Managed Agents session did something weird. Where do errors get reported, and can I see which tool is failing?*

Errors arrive as events. A session reports them through `session.error` events, so check the session's events for those. Next, review the tool results, since tool failures often explain unexpected agent behavior. The session viewer in the Claude Console (beta, open to Developers and Admins) has a side panel called the Inspector, and its **Tools** tab shows each tool's failures along with call counts and median duration. Select a tool there to see its calls and jump to one of them in the transcript.